"Which version do I even install?" Marek, a university sysadmin, has a ticket from a researcher whose Claude Desktop shows `Ask your admin to set up Claude on <host>` when it starts an SSH remote session. The ticket has only the card's title. The researcher's laptop has `sshHostProgramsPreinstalled` on, so Marek has to put the right programs on the server.

The card itself holds the answer. Marek asks the researcher to select **View details**, then **Copy details**, and paste the text into the ticket. That text gives the missing versions. For Claude Code it can give a range, and any version in the range works, so Marek doesn't need one exact build.

If the copied text names no versions, Marek asks for `ssh.log` from the logs directory on the researcher's device, which names each missing file.